A made-up 22% loading on wages would skew the margin of every job the same way, and the skew would be invisible. That example explains why Claude is barred from inventing a labor burden rate, the loading added to raw wages in job costing. If the owner has supplied no rate, raw wages get allocated to jobs and labeled as raw. The rule and the 22% illustration both come from payroll-prep, a skill in Anthropic's small-business plugin.